Two engineers have each finished a change to a Claude for Legal plugin and disagree about the release number. One added a behavior to an existing skill; the other added an entirely new skill. The contributing guide in anthropics/claude-for-legal, Anthropic's repository for these plugins, settles it. Contributors bump the plugin version on a material change, and the size of the bump depends on what changed:

- **Patch bump:** behavior additions.
- **Minor bump:** new skills or new required inputs.

The first engineer's change therefore calls for a patch bump, and the second engineer's calls for a minor bump. Had the first engineer made an existing skill require a new input, that change would have needed a minor bump as well. The rule appears among the guide's workflow notes for anyone writing or editing a plugin.